A podcast network asks its agent, "What's on the screen?" hoping to learn which audio file is open and what the tiny export message at the bottom says. The answer describes the window layout and skips the fine print.

The agent runs Claude Opus 5.5 on the Claude API with the computer use toolset (`computer_toolset_20260801`). Its `zoom` member inspects a region at full resolution, and Claude uses it when asked about small text or particular elements that are illegible at the screenshot's default resolution: file names in a sidebar, tab titles, status-bar text, line numbers, button labels. If Claude isn't zooming when expected, aim the question at a specific region or element instead of the whole screen. "What does the status bar say about the export?" or "Which file name is highlighted in the sidebar?" suits this case.